A GitLab or Bitbucket server that your company hosts may carry a certificate signed by the company's own certificate authority (CA). In that situation, among others, the Claude Code `/ship` command can print a message containing `because it doesn't trust the server's certificate`, and Claude Code can't use the server's web API. The fix has two parts: point `NODE_EXTRA_CA_CERTS` at the CA file, and then restart Claude Code.